Several export files sit in a food-packaging plant's folder, and the data analyst who looks after them has a worry. If the production report runs at 4am and it is unclear which dates to cover, who answers the question?

Nobody has to. The unattended morning-report run in Claude for Manufacturing, a plugin in Anthropic's claude-plugins-official repository, is written to ask nobody anything. An attended run would ask which date range to use, or which export to use when several are present. The unattended run instead takes the production-day range from the `## Plant context` block and says which it used.

The plugin's scheduling document explains why. There is no one at 4am to answer, and a run that blocks on a question produces nothing. It counts nothing as worse than a partial report, because nobody finds out until the meeting.